A text search for outdated Claude API calls yields a checklist, and a second, independent view helps confirm it. For the Python SDK's 0.x to 1.x upgrade, static type checking supplies that view. Install `anthropic` 1.x, run the checker, and compare its errors with the checklist. It catches almost every required change but not all of them, so it complements the search. Either `pyright` or `mypy` serves this purpose.